`mcp.makebox.ai` is the address that the Claude marketplace gives for the connection inside its plugin for following rival Etsy shops and viewing their public sales, reviews and listing counts. The connector that reaches this address is named Makebox, and the plugin that comes with it is Competitor Shop Tracker for Etsy.